**What does edit access actually allow in Claude Design? Can editors ask Claude for changes?**

A person given "Can edit" access to a shared Claude Design design can alter the design directly and put notes on the canvas, the pannable, zoomable surface where the screens sit.

Sending requests to Claude through comments has one more condition. An editor who belongs to your organization can send a comment to Claude as a request. That works by turning on comments, clicking an element, writing the change, and leaving Send to Claude checked; Claude makes the change and answers in the comment thread. The ability is given to editors in your organization, so don't count on it for an editor from outside. You set each person's access level under Share.